Computer use (beta) is the Claude Enterprise custom role capability that lets Claude see the screen and use the apps a user allows, in Chat and Cowork unified and in Claude Code (the Code tab in Claude Desktop, and the terminal on a Mac). It is rolling out to organizations gradually. The two bulk Capability access settings treat it differently. A role set to "All capabilities" includes computer use. A role set to "All generally available" doesn't include it, unless that role is left selected when computer use is turned on.